Getting one skill to several people in Claude depends on the plan. Free, Pro, Max, and Ultra users each upload skills to their own accounts. Team and Enterprise organizations have more routes. An owner who wants every user to have a skill adds it through organization settings, which is called provisioning. A member can pass a skill to colleagues, known as sharing, provided an owner has enabled it. A member can also hand it to the organization once an owner has turned that option on, and this route is publishing.